# Worked example: a team moves Claude Code to Claude Models on Google Cloud (Anthropic managed)

Dana administers a Google Cloud project that is ready for the Anthropic managed service, where Anthropic operates the Claude API and developers sign in with Google credentials. She wants her team's Claude Code sessions to use it.

An individual would add three variables to the `env` block of `~/.claude/settings.json`, preserving whatever else the file holds. For a team, the same block goes in a managed settings file on each developer's machine, and Dana places it there:

```json
{
  "env": {
    "CLAUDE_CODE_USE_ANTHROPIC_GOOGLE_CLOUD": "1",
    "ANTHROPIC_GOOGLE_CLOUD_PROJECT": "my-project-id",
    "ANTHROPIC_GOOGLE_CLOUD_WORKSPACE_ID": "wrkspc_01AbCdEf23GhIj"
  }
}
```

`CLAUDE_CODE_USE_ANTHROPIC_GOOGLE_CLOUD` routes the model requests; the remaining two name the project and the workspace.

Ravi starts Claude Code and is asked to log in. No Anthropic account login is needed here, so he treats the prompt as a reason to check his setup. The routing variable is `1`, but `claude --version` prints something older than 2.1.307. He runs `claude update`.

Mei's `/status` shows another provider. Her shell has `CLAUDE_CODE_USE_BEDROCK` set, so she removes it, looks for `CLAUDE_CODE_USE_FOUNDRY` and `CLAUDE_CODE_USE_ANTHROPIC_AWS` in her shell and settings files as well, and restarts Claude Code so that the change applies. She leaves `CLAUDE_CODE_USE_VERTEX` alone, because the Google managed switch can stay set.

Both then take Claude Code 101 and skip each step that logs in to an Anthropic account, since Claude Code reaches Claude through the project. In Claude Platform 101 they likewise pass over steps about API keys or credit, as this service uses no API keys and bills through Google Cloud.